An inventory app at a bicycle repair cooperative sometimes shows the wrong stock count, and the volunteer who maintains it, Dele, has a habit of changing the first suspicious line he sees. The bug keeps returning. He wants a process that stops him from patching before he understands the problem.

The Superpowers plugin for Claude Code includes a systematic debugging methodology with four phases. The first is root cause investigation, followed by pattern analysis, then hypothesis testing, and finally implementation. Superpowers requires the root cause investigation to happen before any fixes are made. For Dele, this means the session begins with finding out why the count drifts, and edits to the code wait until the last phase, after the patterns have been examined and a hypothesis has been tested.